To change one commercial figure without repeating the whole setup, a Claude for Manufacturing user can say "our burden went up," "change our margin" or "update our labour rate." Steps 1 to 9 are skipped, and nothing but the `### Commercial rates` section is written, once the user says yes. The exception is a rate held in an `MFG_*` environment variable, which chat cannot alter: Claude is told to identify it by name as set in the environment and point to the variable. This is a partial re-run of Step 10 in the `onboarding` skill.